**Q: Before I commit our iOS app to the Claude for Foundation Models Swift package, what will I be giving up compared with calling the Messages API directly?**

The package, currently in beta, lets you use Claude through Apple's Foundation Models framework, and it leaves out features that Apple's provider protocol cannot represent. Those include:

- Prompt caching controls
- Stop sequences
- Batch processing
- The Files API
- Token counting
- Beta headers

Read that list as named examples of a general rule: any Messages API feature with no counterpart in Apple's protocol is absent. Note also that only the caching *controls* are missing. The package still applies prompt caching automatically, but you cannot set the cache TTL or choose where breakpoints go.